Do you own the domain, and can you edit its DNS records? Ask both questions before publishing a Linked billing app in the Claude Platform OAuth beta. Ownership matters because a hosting service's shared domain isn't accepted. DNS access matters unless the domain is one that your organization proved earlier. The address these conditions apply to is the app's homepage, which you enter in the Claude Console before publishing, either through the **Prove your domain** checklist step or on the **Appearance** tab.